Calling a tool is correct in every case of a certain eval for a Claude API assistant, so each round of prompt tuning rewards more tool calls and nothing penalizes needless ones. An eval made only of requests that deserve refusal, or only of situations that deserve escalation, skews tuning the same way, as does a search-only suite. Including cases where the behavior should not occur prevents this one-sided optimisation, a requirement that Claude Platform's eval health checklist names both-directions coverage.